**Decision guide: staying on Claude Mythos 5 or planning a move to Claude Mythos 5.2**

Claude Mythos 5.2 is the current Mythos model, so a verified organization that runs Claude Mythos 5 (`claude-mythos-5` on the Claude API) has to decide when to migrate. Three checks inform that decision.

**How much time remains?** Anthropic retires Claude Mythos 5 no sooner than June 9, 2027. If your workload ends well before then, retirement does not force a move. If it runs longer, follow https://platform.claude.com/docs/en/about-claude/model-deprecations, the "Model deprecations" page, which tracks lifecycle status and retirement commitments across all Claude models.

**What happens to the bill?** Claude Mythos 5 costs $10 per million tokens (MTok) of input and $50 per MTok of output, and the Batch API takes 50% off both. Prompt caching reads are priced differently by model: 10% of the base input price on Claude Mythos 5, which is $1 per MTok, and 2.5% on Claude Mythos 5.2. A workload with many cache reads therefore needs its own calculation. Take the figures from the Pricing page, https://platform.claude.com/docs/en/about-claude/pricing, where the complete price list includes batch discounts and prompt caching rates.

**Which string does your configuration hold?** The identifier depends on the platform, and Amazon Bedrock calls this model `anthropic.claude-mythos-5`. If you are unsure how model IDs, aliases and pinned snapshots work, read "Model IDs and versioning" at https://platform.claude.com/docs/en/about-claude/models/model-ids-and-versions before editing anything.

Teams that choose to move can then use the Claude Mythos 5.2 migration guide, which describes what changes from Claude Mythos 5.